**What Claude for Word can read**

*New to this. When I use Claude inside Word, does it just see the body text? Can it look at my other Word files?*

It sees more than the body text, but only in one document. Claude for Word reads the content of the document you currently have open, including text, comments, tracked changes, footnotes, tables, and bookmarks. A reviewer's comment or a tracked deletion is therefore part of what Claude reads. In Word, the add-in only accesses the document you have open, not your other documents. For highly sensitive or regulated data, follow your organization's data handling policies when deciding whether to use the add-in with a given file.